**Worked example: a two-turn smoke test for a Claude Code runner image**

A team on an Enterprise plan uses a Claude Code self-hosted environment, a public beta feature on Team and Enterprise plans that runs cloud sessions on a runner image the team maintains. Their bash script shares a host with the test runner, whose Stop hook appends each final reply to `$E2E_REPLY_DIR/<session_id>.txt`. The host has Claude Code v2.1.224 or later, which `--environment` and `--ref` require.

Turn one asks for an exact string, called a sentinel, and records the new session's ID:

```bash
TURN1="e2e-probe-$(date +%s)-$$: say exactly 'ok: custom tools are reachable' and nothing else"
EXPECT1="ok: custom tools are reachable"
create_json=$(claude -p "$TURN1" --environment "$CLAUDE_TEST_ENVIRONMENT_ID" \
  --ref "$TEST_REPO_REF" --output-format json < /dev/null)
SESSION_ID=$(jq -er '.session_id' <<<"$create_json")
```

`--ref` fixes the checkout at the named ref, and `TEST_REPO_REF` falls back to `main`.

The script then polls the reply file once per second with this test, where `$f` is the file and `$expect` is the sentinel:

```bash
[ -f "$f" ] && grep -qF -- "$expect" "$f"
```

It gives up with a failure after 90 seconds, a limit the team tunes to the environment's cold-start time.

Turn two posts to the existing session and checks that the CLI reported success:

```bash
TURN2="e2e-probe-followup-$(date +%s): say exactly 'ok: follow-up delivered' and nothing else"
EXPECT2="ok: follow-up delivered"
followup_json=$(claude -p "$TURN2" --cloud "$SESSION_ID" --output-format json < /dev/null)
jq -e '.ok == true' <<<"$followup_json" >/dev/null
```

The same polling then waits for `EXPECT2`. These prompts and sentinels are placeholders for whatever exercises a given setup, so the team later rewrites `TURN1` to have Claude run one of its custom MCP tools and sets `EXPECT1` to that tool's output.